**Mode `0600` and locking on the MCP Inspector's secrets file**

Mode `0600` is what the MCP Inspector sets when it writes its file secret store, and it tightens the permissions again at each startup. Should that be impossible, as with a file that has another owner or sits on a read-only mount, both the log and the settings footer report it. A lock kept beside the file makes concurrent Inspectors safe: they take turns on it, and each write is checked by reading it back. A CLI run alongside a web session is one such case.